**Cutting manual invoice entry and routine HR requests**

Hours of manual data entry are saved when invoice data is validated and approved transactions are moved into an ERP system with Claude's help. Routine HR work is handled in a similar way, with PTO approvals, steps in onboarding and lookups of employee data among the examples. These finance and HR uses are reported for customers of Workato, the agentic orchestration company, in a case study that Anthropic published.